Disputing a parking charge through a city parking app takes the agent very few turns: it fetches the garage log, reads it and replies. The developer had heard that reusing context is usually the biggest saving available and wonders why it looks modest here.

Prompt caching on Claude Platform bills content that a later request re-reads as a cache read, so the benefit grows with the number of re-reads. Short sessions offer few.

Anthropic's Claude Managed Agents sessions on Claude Haiku 5.5 had this shape. The median was 4 requests, and most input tokens arrived as tool results on the second or third request, to be read from the cache only once or twice. The uncached token cost came to 1.7 times the cached cost in both the October 7 and October 8, 2026 runs. Claude Managed Agents applies the caching itself, so the developer should budget for session length.